**Q: At the end of a latency comparison on our Claude API eval, I assumed I'd hand my manager one winner. Is that right?**

Plan on two. A measured latency search, the staged process that weighs many latency changes for a Claude workload, selects a pair of results:

- the best result at no more than today's cost
- the best result within the cost limit per task

The cost limit per task is the spending ceiling for each task, settled along with the plan. The first result shows what you can gain without paying more than you do now, and the second shows what you can gain up to that ceiling. Both are re-run in a fresh pass and reported, and the decision between them is left to your side.